Two questions about code in Claude chats have separate answers in the Compliance API's effective organization settings. Whether Claude may execute code in the cloud and create files is answered by `code_execution_enabled` (admin setting "Cloud code execution and file creation"), which does not cover Cowork or Claude Code, since those have their own settings. Whether that chat code can reach the network is answered by `code_execution_network_egress_enabled` (admin setting "Network access"). With code execution off for chats, the network value reads false, even where Cowork does have network access.